**We tested a customer's traffic on Bedrock, every call succeeded, so EFS must be covering it. Right?**

A successful call doesn't prove that. On Amazon Bedrock, a request that names no project can be served without Enterprise Frontier Safeguards (EFS), and it raises no error. For EFS to apply, each request needs three things:

- It goes to the `bedrock-runtime` endpoint in the Region of the end customer's project.
- It names that project.
- It names the user profile linked to the project, which is what identifies the end customer to Anthropic.

The two omissions behave differently. Leave out the profile, or send one that isn't the linked one, and the request fails with a 400 error. Leave out the project and nothing may alert you, so verify in your own code that the project ID is sent.